At a consulting firm, Elena pastes company facts into a chatbot's prompt by hand every time she needs a summary. She would like to see how an agent could fetch that material itself.

Stage 1 of the guided demo in Anthropic's Agent SDK workshop (`anthropics/agent-sdk-workshop`, folder `01-guided-demo`) shows this. Turning on the `ENABLE_TOOLS` switch lets the agent look things up while it prepares a company briefing. Elena flips that switch in `config.py`, the only file she edits, and reruns the demo from the repository root:

```
./workshop demo
```

To see where the ability comes from, she can peek at `tools.py`. That Python file defines the research tools, each marked with the `@tool` decorator. Stage 1 follows Stage 0, the baseline in which the agent only chats with a system prompt.